Cloud sandboxes in Claude Managed Agents that run with `limited` network access started having more of their calls rejected by the Claude API on December 15, 2026. One example of a refused call is a request that carries an API key or token belonging to another organization. The errors reached sandboxes in stages, so they did not appear in every sandbox at the same moment.